A backend developer was handed a ticket that read, "Let customers log in with the account they use for Claude." She needed to know where the work began.

It begins in Claude Console. To add support for Sign in with Claude, which Anthropic released in beta on December 16, 2026, a developer creates an app in Claude Console and then follows the steps in the docs. The result lets users create an account or log in with their Claude account. Anthropic describes two places where the option can be offered: from the MCP server of a plugin, which connects Claude to an app or tool, and on the login page of the developer's own app or website. Her first task is creating that app in Claude Console.